**Keeping new vault credential secrets out of the database**

Vault credential secrets in self-hosted Claude Managed Agents can end up in two places, depending on when the server stored them. Earlier secrets remain in the database and are not moved, while the secret of each credential created after the switch goes to a separate service. An inventory of stored secrets should therefore still include the database. The switch that redirects new secrets is configuring a secret manager for the server.